Investigating a GoHighLevel location, or operating it, is a task for which the MakeBox for GoHighLevel plugin for Claude supplies its own component. The location must be authorized. The work draws on two things: MakeBox MCP, through which Claude reaches the GoHighLevel CRM, and the relevant skills bundled with the plugin. That component is listed as makebox-crm-operator.